**Q: I can list the prompts on my MCP server from my Python client, which was nice and easy. Now I want to pull down just one of them and fill in its blanks. What does that method look like?**

Write a `get_prompt` method that forwards two things to the MCP (Model Context Protocol) session: the prompt's name and a dictionary of arguments. Then return the `messages` field of the result.

```python
async def get_prompt(self, prompt_name, args: dict[str, str]):
    result = await self.session().get_prompt(prompt_name, args)
    return result.messages
```

The type hint on `args` is `dict[str, str]`, so both the argument names and their values are strings. For a prompt named "format" that expects a `doc_id` parameter, `prompt_name` would be `"format"` and `args` would hold a `doc_id` key with the document's ID as its value. The blanks are filled in by the server's prompt function.